**Reply from an internal platform team: "Our summarizer stopped working on the 22nd"**

Thanks for pasting the full Claude API error body, because the wording identifies the cause. Your message opens with "You have reached your API usage limits", says that the organization has crossed its monthly API usage threshold, set based on its API tier, and closes with "You will regain access on 2026-09-01 at 00:00 UTC." That text means we have hit the monthly spend cap, which is the most our organization can spend on the API in one calendar month.

We are on the Start tier, where the cap is $500 USD. The Build tier allows $1,000 USD. Both the cap and the control for setting our own limit are under Spend limits in the Claude Console, at `platform.claude.com/spending/spend-limits`.

You asked whether more retries would help. They would not. The Claude SDK retries automatically, and each of those attempts fails while usage is paused. Access comes back at 00:00 UTC on the first day of next month, or earlier if we obtain a higher limit. Moving to a higher tier restores it.

To confirm our tier yourself, open the Console's Rate limits page at `platform.claude.com/spending/rate-limits`, which lists the tier and current limits. Your colleague's screenshot showing **Custom tier** comes from a different organization, one on Claude Platform on AWS. That page displays **Custom tier** for every organization on Claude Platform on AWS and on Claude Models on Google Cloud (Anthropic managed), whatever its usage tier. The Start, Build and Scale caps still apply there, although details such as how spend is counted and how the cap is raised differ by platform.